Rising Academies was founded in Sierra Leone in 2014. The organization aims to improve learning outcomes in the places that need it most, and it uses a blend of high-tech and low-tech learning solutions to do so. At the time of Anthropic's customer case study on its Claude-based tools, Rising Academies was working with 1,000 schools across Africa and supporting more than 300,000 students through its programs.